**I assumed I could skip straight to a performance report with the Realize Plugin for Claude, without any account lookup. Is that right?**

No, the account lookup comes first. In the Realize Plugin, listed in the Claude plugin marketplace, the accounts component discovers Realize accounts and captures the `account_id`, the identifier that every other Realize MCP tool requires. The Realize MCP is the plugin's connection to mcp.realize.com. Because the other tools depend on that identifier, accounts must run before any campaign or report query. A request for a performance report therefore starts with accounts resolving the `account_id`, and the report query follows after that.